# Review: managed settings for a gateway, before turning on the Enterprise Admin Console

An organization plans to manage Claude Code in the terminal from the Enterprise Admin Console, with a gateway as its connection. The **Gateway base URL** on the **Connection** page is `https://gateway.example.com`. The computers' current managed settings look like this:

```json
{
  "forceLoginMethod": "gateway",
  "forceLoginGatewayUrl": "https://gateway.example.com",
  "allowedProviders": ["customEndpoint"],
  "model": "<model name for the previous provider>",
  "env": {
    "ANTHROPIC_BASE_URL": "https://Gateway.Example.com/"
  }
}
```

**Blocking: the two login keys.** Delete `forceLoginGatewayUrl`, and stop setting `forceLoginMethod` to `gateway`. Switching it to `console` doesn't help, because either value makes Claude Code refuse the sign-in to the organization.

**Blocking: the gateway address.** `allowedProviders` has to include the console's provider, and `customEndpoint` is the right entry for a gateway. The managed `env` must also set `ANTHROPIC_BASE_URL` to the **Gateway base URL**, with a lower-case host and without a trailing slash. The current value breaks both rules. If the organization later moves to a cloud provider through a base URL that isn't the provider's own service address, it needs `customEndpoint` beside the provider's entry and that exact address in the managed `env`, for example as `ANTHROPIC_BEDROCK_BASE_URL`.

**Remove: `model`.** This key persists beside the console settings, as do `fallbackModel` and `modelOverrides`. The name here belongs to a different provider than the connection.

**Question: do any computers use a policy helper?** A computer that does ignores the console, and neither `forceLoginOrgUUID` nor `allowedAdminConsoleOrgUUIDs` changes that.

Suggested result:

```json
{
  "allowedProviders": ["customEndpoint"],
  "env": {
    "ANTHROPIC_BASE_URL": "https://gateway.example.com"
  }
}
```